**Q: My job runner marks a task as done whenever the TypeScript Agent SDK result has `subtype: "success"`. That's all I need to check, right?**

It isn't enough. An `SDKResultMessage`, the final message with `type: "result"`, can have `subtype: "success"` and `is_error: true` at once. That combination appears when the turn ended in an error such as a failed API request. A runner that looks only at the subtype records those turns as finished work.

Test both fields:

```typescript
if (message.type === "result") {
  const succeeded = message.subtype === "success" && !message.is_error;
  console.log(succeeded ? "done" : "failed");
}
```

When an API error terminated the conversation, the success arm's `api_error_status` field holds its HTTP status code, which is useful to log next to the failure.